`actor.type` is the discriminator inside the `actor` field of an Activity object from the Claude Compliance API Activity Feed. Because `actor` is a discriminated union, this value decides which sibling fields exist. Seven values are documented:

- `user_actor`
- `api_actor`
- `admin_api_key_actor`
- `unauthenticated_user_actor`
- `anthropic_actor`
- `system_actor`
- `scim_directory_sync_actor`

As an illustration, `user_id` accompanies `user_actor`, whereas `api_key_id` accompanies `api_actor`.